**Capacity planning question: how much storage does a session hold in self-hosted Claude Managed Agents on Kubernetes, and only while it's running?**

By the sandbox chart's defaults, every session has a 10 GiB volume for its `/workspace` directory. Count that volume for idle sessions too. It stays after the session's pod goes away, which is how the session's next message finds the files that earlier turns wrote.

Check your storage class's reclaim policy as well. If the policy is `Retain`, a volume's disk and the files on it outlast any deletion, and that includes an uninstall.